**Q: I never made a `study-plan.yaml`. Doesn't that mean my `--session` results in the claude-for-legal law-student flashcards skill go unrecorded?**

No, they are still saved. When a `--session <n>` run (a focused session of N cards) ends, the flashcards skill appends the results to `session_history` in `study-plan.yaml`. If that file doesn't exist, it writes to `~/.claude/plugins/config/claude-for-legal/law-student/session-history.yaml` instead.

The skill's example entry shows the recorded fields: date, subject, type (`flashcards`), n_cards, right, partial, wrong and stuck_topics.

```yaml
session_history:
  - date: 2026-05-08
    subject: Contracts
    type: flashcards
    n_cards: 5
    right: 3
    partial: 1
    wrong: 1
    stuck_topics: [parol-evidence-rule]
```

In that entry, five Contracts cards produced three right answers, one partial and one wrong.